**The `prompt.id` attribute**

In Cowork's OpenTelemetry events (monitoring on Team and Enterprise plans), `prompt.id` is a UUID v4 identifier that links all events produced while processing a single user prompt. One prompt may lead Cowork to make multiple API calls and run several tools, and the attribute ties those events back to the prompt that triggered them. Filter events by a specific `prompt.id` value to trace all of that activity.